When Anthropic's checks receive the text `redacted-by-agent-proxy` as a header or query value, Claude Code's self-hosted Agent Proxy has substituted it for the real one. Because the real value is no longer available to compare, any rule that blocks requests by comparing it no longer matches. Headers get this treatment when they are named in `SELF_HOSTED_AGENT_PROXY_REDACT_HEADERS`. Query parameters get it, best-effort only, when they are named in `SELF_HOSTED_AGENT_PROXY_REDACT_QUERY_KEYS`.